# Worked example: which devices need `downloads.claude.ai`?

An administrator runs Claude Desktop on third-party (3P) with Amazon Bedrock on four groups of devices. On all of them, the keys that turn off Anthropic connections are set: crash reporting, product analytics, non-essential services, auto-updates, the Web Fetch domain check and, where the key exists, the model catalog. None of the devices runs Linux. The question is which groups still reach `downloads.claude.ai`.

**Group A: standard installer, no Enterprise Admin Console, no optional features.** These devices need the host. At session start they download the VM workspace bundle and the Claude CLI binary from it. No other Anthropic-operated egress remains, and Bedrock is the only additional requirement.

**Group B: offline installer variant, otherwise like A.** The host isn't needed. Bedrock alone is required.

**Group C: configured from the Enterprise Admin Console, on Claude Desktop 20.10192.0 or later.** The app requests the model catalog from `downloads.claude.ai`, and the console has no key to stop it. This group has further Anthropic traffic too: `api.anthropic.com` for configuration at launch and at each check (every 10 minutes by default), and `claude.ai` at sign-in.

**Group D: like A, plus SSH remote sessions and a Python-based desktop extension.** Besides the downloads of Group A, SSH remote sessions pull their remote-session components from the host. The extension could make the app request helper programs such as the `uv` package manager, but `disableAutoUpdates` is `true` here, so that request doesn't happen.